`anthropics/claude-code-action@v1` uses Workload Identity Federation, its keyless authentication to the Claude API, through four inputs. They are `anthropic_federation_rule_id`, `anthropic_organization_id`, `anthropic_service_account_id` and `anthropic_workspace_id`. The last can be left out when the federation rule targets a single workspace.

```yaml
- uses: anthropics/claude-code-action@v1
  with:
    anthropic_federation_rule_id: fdrl_xxxxxxxxxxxx
    anthropic_organization_id: 00000000-0000-0000-0000-000000000000
    anthropic_service_account_id: svac_xxxxxxxxxxxx
    # Optional when the federation rule targets a single workspace:
    anthropic_workspace_id: wrkspc_xxxxxxxxxxxx
```